A freelance developer wants to try a website-audit agent on his everyday laptop. The laptop also runs the self-hosted Claude Managed Agents quickstart stack, and starting a worker there looks convenient.

A worker executes the agent's tools, and the agent gets an unrestricted shell that runs as him. Its commands can read everything that he can. On the machine that runs the quickstart stack, that includes the keys in `.env`. A disposable machine is therefore preferred for a local experiment.

Two rules apply to workers you run yourself. Keep the server API key, the key that clients use to call the server, off the machines that run workers. Run the workers in a container or VM that holds nothing you need to protect. His laptop, full of project files and keys, meets neither rule.